**Timeline: the later stages of an AI-driven code modernization**

Anthropic's September 23, 2026 article "How to prepare for AI-driven code modernization projects" lays out six steps. Steps 1 through 3 define the target, the certificate (conditions for a correct change) and the promotion policy (the tiered review path to production). The later stages run as follows.

**Step 4: prerequisites.** Five items fall under security and compliance. Claude Code needs a model access path approved for source code. The agentic workflow gets least-privilege access, with no production credentials and write access only to modernization branches. Secrets and PII are masked or scrubbed from the modernization branch. Each change is traceable, its PR linked to certificate evidence and an agent transcript. New dependencies pass through license and vulnerability checks.

**Step 5: refinement.** Subject-matter experts (SMEs) review Claude's work as needed, including extracted rules and codebase-specific skills, before downstream work depends on it. As the workflow is tried on small parts of the codebase, they inspect its changes, the agents' process, and the evidence that the certificate was met.

**Step 6, pilot.** The team completes the modernization end to end on a small part of the codebase, which includes reviewing and landing changes through the promotion policy. Token usage measured here is extrapolated to estimate a cost floor. Anything the pilot couldn't see, such as reconciliation on a live codebase, stays an unknown.

**Step 6, full run.** After fixing problems while they are cheap and repeating until confident, the team scales to the whole codebase.

**Afterward.** Besides modernized code, the organization holds the workflow, a written certificate, a promotion policy accepted by change management, and an evidence trail for each landed change. The article advises codifying this playbook for reuse in the next upgrade or rewrite.